**Walkthrough: following one PHP request from first message to last**

Suppose a PHP application asks `claude-opus-5-6` about the weather in Paris and the sum of 15 and 27. It uses the tool runner, a beta part of Anthropic's PHP SDK, with two tools already defined as `BetaRunnableTool` objects.

```php
$client = new Client();
$runner = $client->beta->messages->toolRunner(
    maxTokens: 1024,
    messages: [
        ['role' => 'user', 'content' => "What's the weather like in Paris? Also, what's 15 + 27?"],
    ],
    model: Model::CLAUDE_OPUS_5_6,
    tools: [$getWeather, $calculateSum],
);
```

`$runner` is an iterable of Claude's messages, so `foreach ($runner as $message)` visits them one at a time. At each step the runner looks for a tool use, meaning a request from Claude to run a tool. When it finds one, it executes the tool, returns the result to Claude without any code from the application, and hands over Claude's next message.

Three events can end the sequence:

1. Claude sends a message that contains no tool use.
2. The runner reaches its iteration cap, if the application set one. PHP names the cap `maxIterations`, as C# does. The same setting is `.maxIterations()` in Java, `MaxIterations` in Go, and otherwise `max_iterations`.
3. The loop body executes `break`, which is allowed on any iteration.

An application that has no use for the steps in between can replace the `foreach` over the runner with one call:

```php
$finalMessage = $runner->runUntilDone();
foreach ($finalMessage->content as $block) {
    if ($block->type === 'text') {
        echo $block->text, "\n";
    }
}
```